A hobbyist developer named Hana wrote a small program that runs on a user's own computer and gives Claude tools for organizing photo folders. She packaged it as a single bundle, planning to have it listed publicly, and now cannot find where to send the package.

Hana's program is a local MCP server, and her package format is an MCP Bundle (MCPB). That route into Claude's Connectors Directory is closed: desktop extension listings there are deprecated, and local servers packaged as MCP Bundles are no longer accepted. The **MCP connector** option in the developer portal will not take it either, since that option is for remote servers with an `https://` URL.

The supported path is a plugin. Hana includes her local MCP server in a plugin and submits the plugin, following the plugin submission process instead of the connector one.